**Q:** Are the dates on Claude Tag Bundle credentials Unix seconds? My Go parser needs to know, and one of them looks empty.

**A:** They're RFC 3339 timestamps, not Unix seconds. That holds for all three in the beta Claude Tag API for Claude Enterprise organizations: `created_at` (when the credential was added), `updated_at` (when it last changed) and `last_used_at` (when it was last used).

The empty one is probably `last_used_at`, which is `null` until the credential's first use. The Go SDK shows that as `time.Time{}` on `LastUsedAt`; Python and Rust show `None`, Ruby `nil`, and Java `Optional.empty()`. Even once it has a value, `last_used_at` can trail the most recent use.